**Profile in Quotations: Ran Liu of Amira on AI and Reading Instruction**

Ran Liu is Chief AI Scientist at Amira, whose AI reading tutor uses Claude for comprehension dialogues. Anthropic's customer case study on Amira Learning quotes Liu on several topics.

**On the opening created by language models.** Amira had long been strong in foundational word recognition, with room left to improve comprehension tutoring. Liu said the arrival of LLMs (large language models) offered a chance "to teach reading comprehension in a dynamic and natural way," as an expert human tutor would.

**On choosing Claude.** Safety mattered as much as performance in Amira's selection process, and Liu pointed to Anthropic prioritizing "safety and accuracy in their models." Liu also credited Claude's consistently good performance on language tasks, which made it "well-suited for the dialogues that power comprehension tutoring in Amira."

**On educators.** In Liu's view, AI supports human teaching and does not replace it. "We need to work closely with teachers, administrators, and literacy coaches – the people who are closest to the students," Liu said. The principle Liu drew from this was that AI should assist teachers and that teachers' needs should determine how AI is used.

**On what comes next.** When the case study was written, Amira planned to continue improving its technology with Claude, especially by training the LLM to exercise more Science of Reading expertise. Liu said that a Claude model with deep science of reading expertise "would be transformative" and noted that it could significantly enhance multiple aspects of the product.